The Claude Admin API is one set of endpoints, all located under `https://api.anthropic.com/v1/organizations/`. Two kinds of organization call it: Claude Console (Claude Platform) organizations and Claude Enterprise (claude.ai) organizations. Each kind authenticates with different Admin API keys, and each has access to a different subset of the endpoints, so sharing a base URL does not mean sharing every capability.